**Four mistaken readings of the EFS Amazon S3 Terraform file, corrected**

The seven-role Terraform file for a customer-held Enterprise Frontier Safeguards (EFS) bucket is easy to skim wrongly.

*"The customer can apply the published copy."* The published copy exists so that people can review each role's full policy. The customer runs only the file from the **Connect storage** dialog box. One of the file's outputs, `TemplateVersion`, reports the version of the file.

*"The outputs are just the role ARNs."* Seven of the eleven are: `IngestRoleArn`, `ReadRoleArn`, `MaintenanceRoleArn`, `MediaErasureRoleArn`, `VerifyRoleArn`, `TranscriptsRoleArn` and `ReviewRoleArn`. The rest are `TemplateVersion`, `BucketName`, `KeyArn` for the KMS key that encrypts the bucket, and `BucketRegion`, which gives the region of the bucket and key.

*"The transcripts and review roles survive if the other roles are destroyed."* They sit in a separate resource block and are named `anthropic-efs-<role_digest>-transcripts` and `anthropic-efs-<role_digest>-review`, but that block depends on the five retained-data roles. Destroying those five takes these two with them.

*"All review writes follow one rule."* Every write by the review role must use SSE-KMS with the bucket's key, and none is allowed under the source identity `anthropic-efs-review-removal` (a source identity is the name that the caller sets when assuming the role). The rules differ beyond that. The statement for `review-summaries/*` and `review-notices/*` adds this condition:

```hcl
Null = { "s3:if-none-match" = "false" }
```

The request must therefore carry `If-None-Match`, which limits the role to creating new objects in those prefixes. The statement for `review-cases/*` lacks the condition. No statement lets the review role write or delete under `review-responses/*`, which it can only read and list.